Anthropic verifies a proxy's server certificate only against certificate authority (CA) certificates that are neither expired nor revoked, so dates matter for a Claude Enterprise MCP tunnel. Swapping in a new CA, a new server certificate, and a new connect token in time is not on Anthropic's list of tasks. The shared responsibility model gives that work, and the tracking of expiry dates it depends on, to the organization.